**Prediction columns added by `map_query_to_reference`**

`map_query_to_reference`, the pipeline function in the scArches (single-cell architecture surgery) guide of the scvi-tools skill in Anthropic's bio-research plugin, adds three `obs` columns, and only for scANVI models. `predicted_cell_type` comes from `query_model.predict()`. `prediction_confidence` is each cell's maximum probability from `predict(soft=True)`. `confident` is a boolean that is true at or above `confidence_threshold`, which defaults to 0.5.

```python
if model_type == "scanvi":
    adata_query.obs["predicted_cell_type"] = query_model.predict()
    soft = query_model.predict(soft=True)
    adata_query.obs["prediction_confidence"] = soft.max(axis=1)
    adata_query.obs["confident"] = adata_query.obs["prediction_confidence"] >= confidence_threshold
```